**A block that begins with a newline: handling "\nsky_color: " from Claude**

The text "\nsky_color: " can arrive as a single block in a cited Claude API extraction. It closes the previous line and opens another that a later block, "blue", completes. Elsewhere one cited block may hold an entire "field: value" line. Because blocks and lines do not correspond one-to-one, code appends each block's text to the current line in sequence and breaks wherever a newline character occurs. Every line that received some of a block's text also receives that block's `citations`.